**Q: Is there an official Rust library for calling Claude, or do I have to hand-roll HTTP requests?**

There is one. Anthropic publishes the `anthropic` crate as its Rust client library for the Claude API, and you add it to a project with Cargo:

```sh
cargo add anthropic
```

Keep in mind that the crate is in public beta. It is pre-release software under the Apache 2.0 license, and as development continues it may introduce breaking changes that force you to update your code. The license covers the SDK itself, while your use of the Claude API is still governed by your agreement with Anthropic. Bug reports, feature requests and suggestions go to the issue tracker of the `anthropics/anthropic-sdk-rust` repository on GitHub.